**Admin API: one API for Claude Console and Claude Enterprise**

The Admin API covers user management for Claude Enterprise (claude.ai) organizations, so no separate API exists for that job. Its member and invite endpoints live under `/v1/organizations/` and are the very endpoints that Claude Console (Claude Platform) organizations call. The group endpoints and custom-role endpoints belong to the same Admin API, with one restriction: they exist only for Claude Enterprise organizations, and a Claude Console organization cannot use them.